A researcher is puzzled. Typing `claude --bg` inside a new project folder showed her a prompt and then worked, but the same command inside her nightly script, pointed at another new folder, failed with `Workspace not trusted`.

The difference is whether Claude Code can show its workspace trust dialog, the prompt asking her to trust a directory. From a terminal in the background session's own directory, Claude Code displays that dialog and starts the session as soon as she accepts. Where no dialog can appear, she gets the error instead. A script is one such place; restarting a session from a directory other than its own is another.

For the script's folder, she runs `claude` there once, accepts the dialog, and reruns the script.